`TryPickThinking` and `TryPickText` are two of the `TryPick*` methods in the Anthropic C# SDK. Each one narrows a response `ContentBlock`, the union wrapper around a block variant, to a concrete type through an `out` parameter. The first yields a `ThinkingBlock` with its `Thinking` property, and the second yields a `TextBlock` with `Text`. In a Claude response's `Content`, thinking blocks come before the `TextBlock`.

```csharp
foreach (var block in response.Content)
{
    if (block.TryPickThinking(out ThinkingBlock? t))
    {
        Console.WriteLine($"[thinking] {t.Thinking}");
    }
    else if (block.TryPickText(out TextBlock? text))
    {
        Console.WriteLine(text.Text);
    }
}
```